**The recommended data room diligence prompt**

The recommended prompt for M&A diligence in Claude Cowork takes Claude from reading a connected data room to drafting a cited summary:

```
Read every document in the connected data room. Categorize each by type, then for the material contracts extract counterparty, term, change-of-control, assignment, and consent provisions. Flag the material issues and draft the diligence summary with a citation back to the source document and section for every entry.
```

It sorts the room by document type before extracting anything, and it applies extraction only to the material contracts.